Less time spent finding and validating data, a faster path from question to decision, and a single place for research, analysis, and drafting: these are benefits claimed for a Claude connector that draws on Euromonitor International's market intelligence. The claims come from the Claude marketplace listing for Euromonitor Passport, which puts them among the connector's key benefits.